**Choosing a pagination style in the Anthropic C# SDK**

Some Claude API methods return lists in pages. One example in the Anthropic C# SDK is `client.Messages.Batches.List`, which hands back a first page object. From there the SDK offers two ways forward.

**Choose auto-pagination when every item matters and page boundaries do not.** Calling `Paginate()` on the page returns an `IAsyncEnumerable`, the .NET type consumed with `await foreach`. Further pages are fetched automatically as they are needed. Below, `client` is an `AnthropicClient` and `parameters` holds the list parameters:

```csharp
var page = await client.Messages.Batches.List(parameters);
await foreach (var item in page.Paginate())
{
    Console.WriteLine(item);
}
```

**Choose manual pagination when the code should decide when the next page is requested.** This suits a tool that prints one page and then moves on. Three members do the work: the `Items` property holds the current page's entries, the `HasNext()` method reports whether another page exists, and the `Next()` method fetches it.

```csharp
var page = await client.Messages.Batches.List();
while (true)
{
    foreach (var item in page.Items)
    {
        Console.WriteLine(item);
    }
    if (!page.HasNext())
    {
        break;
    }
    page = await page.Next();
}
```

Whichever style is used, the error types to handle are the SDK's usual ones. An error response from the API surfaces as `AnthropicApiException`, and a failure to connect surfaces as `AnthropicIOException`. Wrapping either loop in a `try` block that catches `AnthropicException` handles both, since all of the SDK's exceptions derive from that class.